`conftest.py` is the wrong place to call `httpx2.alias_httpx()` when `respx` or `pytest-httpx` must mock Anthropic Python SDK requests. The SDK uses `httpx2`, and the alias call makes `import httpx` resolve to it, but the call has to precede any import of `httpx`. The plugins of both tools import `httpx` before `conftest.py` runs. Put the call in your own module and have `pytest` load that module first with `-p`.

```python
# early_alias.py
import httpx2

httpx2.alias_httpx()
```

```bash
python -m pytest -p early_alias
```